Routing rules in Claude for Government decide which organization each person joins, an organization being a group of users who share seats and policies. A new person who does not match any rule cannot sign in until a rule that covers them is added. Existing users are affected too, because a change to a rule can move people who already have an account.